Making a change through the Claude Tag API takes a key with the `write:claude_tag` scope, while a read takes `read:claude_tag`. The credential also has to be a scoped API key that is bound at the organization level. On the beta Create Bundle endpoint, `POST /v1/organizations/claude_tag/bundles`, failing either condition brings HTTP 403. A key without the needed scope gets `api_key_scope_missing`, and a credential of the wrong kind gets `organization_level_scoped_api_key_required`.